**Q: What if I typo a name in freeze-shas?**

You get a warning, and the plugin you meant to hold is not protected. `freeze-shas` is the input of the `bump-plugin-shas` action (anthropics/claude-plugins-community) that holds pinned plugins at their current SHA. When a listed name matches no pinned entry, or when the name falls outside the pattern `[a-z0-9-]{2,64}`, the action surfaces it as a workflow `::warning`. This is designed so that a mistyped freeze cannot fail silently. The misconfiguration only warns and does not fail the run, so the intended pin can still be bumped until you correct the name.